Consistent characters, products and brand details across ads, brand films, series, social content and product launch videos are what OpenArt's Claude Marketplace listing promises from end-to-end production. A project handled this way begins as an idea and finishes as a final cut. The feature of the OpenArt video agent platform that does this work is called Director mode.